Sora 2 Image-to-Video prompts rely on written description more than Seedance R2V (reference-to-video) prompts do, according to the QuickDesign skill in anthropics/claude-plugins-community. Sora 2 offers no `@Image1` label for pointing at a reference image, so what the prompt says about subject and setting carries weight. With Seedance R2V the situation differs, since verbose descriptions dilute the reference. The skill's advice for `sora2-i2v` prompts is "Keep it descriptive but tight."